**Scope of Admin API control over API keys**

The Admin API, which manages an organization's members, workspaces, invites and API keys programmatically, works only on keys that already exist. With it you can read a key, give it a new name, or change its status. Creating a key is not among its operations. A new API key comes from the Claude Console (https://platform.claude.com/), after which the Admin API can manage it in those three ways.